**Q: Is the 1M context window exclusive to Anthropic's own API? I thought cloud resellers got a cut-down Claude.**

No. 1M context windows are GA on the Claude API, Claude Platform on AWS, Amazon Bedrock, Google Cloud Vertex AI and Microsoft Foundry. So are Messages, streaming, tool use, PDF input, citations, search results content blocks, adaptive thinking and effort, extended thinking, token counting, and the client-implemented bash, text editor and memory tools.

Bedrock needs a closer look for four models. It serves Claude Fable 5.2, Claude Mythos 5.2, Claude Opus 5.6 and Claude Sonnet 5.6 only on its `bedrock-runtime` endpoint, which has limits of its own, so check what that endpoint lacks. Token counting on Bedrock is unconfirmed for Fable 5.2 and Mythos 5.2.